The practice profile of the commercial-legal plugin, in Anthropic's claude-for-legal repository, includes three groups that govern risk, approvals and NDAs. Risk posture takes one of three levels, conservative, middle or aggressive, and each level has its own meaning for fallback positions and escalation triggers. People records the escalation chain and the approvers, organized by dollar threshold and by clause type. NDA triage preferences describe what green, yellow and red look like for inbound NDAs. All three can be changed with `/commercial-legal:customize`.